**Which outbound destinations a runner VM may reach**

A VM that directly runs a self-hosted Claude Code runner behind the Agent Proxy, now in public beta, gets a short outbound list. It contains the proxy, the hosts required by the VM's own services (a secret manager, for example), and the Anthropic API for as long as direct access to it is open. Where one is available, the main control that enforces this list is a network firewall outside the VM, such as the one your cloud provides.